**Replacing a character-based guess with a real count**

Dividing character length by four was how one developer guessed whether a long support-ticket thread would be too big to send to Claude Opus 5.6. The guess took no account of which model would read the text.

Claude Platform's token counting feature gives a measured figure before the request is sent. It is served by the `/v1/messages/count_tokens` endpoint, which accepts the same structured inputs used to create a message and returns the total input tokens under the tokenizer of the `model` passed. In the Python SDK the method is `messages.count_tokens`:

```python
import anthropic

client = anthropic.Anthropic()

response = client.messages.count_tokens(
    model="claude-opus-5-6",
    messages=[{"role": "user", "content": "Summarize this ticket thread: ..."}],
)

print(response.json())
```

The response holds an `input_tokens` value. That value is an estimate, and the number used when the message is created might differ by a small amount. Calls are free but subject to requests-per-minute limits.